A freelance translator in Groningen works from home and heats the house all day. Before she adds anything to Claude, she wants to know exactly what a comparison tool would do for her: whether it covers gas as well as power, whether it takes her own usage into account, and how she would see the results.

The listing for the Overstappen.nl plugin in the Claude marketplace names three key features that match these questions. First, it compares energy rates for electricity and gas from major Dutch suppliers. Second, it gives tailored recommendations based on the user's consumption or needs. Third, it shows interactive comparison widgets directly in the chat.

Going by the listing, both her electricity and her gas are covered, her daytime heating can count as part of her consumption, and the comparison appears in the conversation itself. The suppliers compared are described as major Dutch ones.